**Worked example: routing a discovery team's three tasks to Claude products**

Suppose a discovery team has three tasks. Each can be matched to a Claude product using the recommendations in Anthropic's Claude Science product guide.

**Task 1: summarize a stack of papers ahead of a program review.** The guide gives this as an example of how a discovery scientist might use Claude Chat. Claude Chat, found at Claude.ai, handles quick queries, conversational drafting and everyday questions for all staff, in a browser, on desktop or on mobile. A medical writer might use the same interface to pressure-test a mechanism-of-action narrative.

**Task 2: analyze a single-cell RNA sequencing (scRNA-seq) dataset.** A computational biologist wants quality control (QC) and clustering, a UMAP view, and then a repeat of the marker analysis on immune cells only. This matches the guide's example task for Claude Science, which it lists as best for end-to-end research analysis with full provenance across literature, pipelines, figures and writeup. Single cell is one of the domain capabilities that ship with the application, together with genomics, proteomics, structural biology, cheminformatics and more. Computational biologists are among its primary users, as are bioinformaticians, research scientists and principal investigators (PIs).

**Task 3: build software that other teams will receive.** Here the guide's rule on outputs decides. Software that ships to other teams is a job for Claude Code, Anthropic's command-line interface for software engineering. An analysis, a figure or a result calls for Claude Science, which is why Task 2 went there and Task 3 does not.